Only production deployments of a car-rental pricing explainer should reach the Claude API. Their tokens include `"team": "pricing"`, the boolean `"production": true`, and a nested `"cluster": {"region": "west"}`. The developer tries to list all three as simple name-and-value pairs.

In a Workload Identity Federation (WIF) rule's `match` block, which decides whether a JWT is accepted, the `claims` matcher is a string-to-string map. Each key is a top-level claim name, and each value is the exact string required. That fits `team`. Nested, numeric, boolean, list or map claims need `condition`, an expression in Common Expression Language (CEL):

```json
"match": {
  "claims": { "team": "pricing" },
  "condition": "claims.production == true && claims.cluster.region == \"west\""
}
```

The JWT must satisfy both matchers. A CEL condition is a security boundary, so keep it as narrow as intended.